Operators of self-hosted Claude Managed Agents can probe an MCP gateway from the command line with both valid and invalid tokens that name an agent. The test needs its own settings file, the ID of an agent that the gateway allows, and a URL at the gateway. A signing key owned by root also calls for `sudo`. The command is `check-gateway`:

```bash
./cma-server check-gateway -config check-gateway.yaml -agent agent_011CYm1BLqPXpQRk5khsSXrs \
  -url https://mcp-gateway.example.com/tickets
```